A podcast-production company keeps its files in Google Cloud Storage and wants the data from its Claude-based show-notes writer to go there as well. The developer has a coworker's checklist for Amazon S3 that reads "bucket, key, roles" and wonders if it is complete for Google's service.

It lacks one item. In the Enterprise Frontier Safeguards (EFS) beta, customer-owned storage keeps workspace data in a bucket in the customer's own cloud account. On Google Cloud Storage, the customer creates four things in that account: the bucket, an encryption key, custom roles, and grants to Anthropic's accounts. The key encrypts the bucket. The grants are what give Anthropic access to it, whereas on Amazon S3 the roles do that job. Her checklist should read "bucket, key, custom roles, grants."